Daniel does quality assurance for a company that makes scheduling software for restaurants. His developers want to add a plugin to their coding agents, and he asks whether it offers anything for handling supporting evidence, keeping notes during a build, or checking the finished work.

The Pathmode plugin in the Claude marketplace, which connects AI agents to a product team's Intent Layer, lists six tools in those areas. Three concern evidence:

```
query_evidence
create_evidence
link_evidence
```

Three concern implementation:

```
log_implementation_note
record_implementation_finding
verify_implementation
```

Daniel matches these to his questions by name. The evidence group has a query, a create and a link tool. The implementation group has `log_implementation_note` for notes, `record_implementation_finding` for findings and `verify_implementation` for verification, which he marks as the one closest to his own job.